**Launching an nf-core analysis on real sequencing data**

To analyze real samples once the samplesheet exists and the genome is confirmed, one command reads `samplesheet.csv` and writes to the `results` directory. Filled in for human RNA-seq data with rnaseq version 3.22.2, it looks like this:

```bash
nextflow run nf-core/rnaseq -r 3.22.2 -profile docker --input samplesheet.csv --outdir results --genome GRCh38 -resume
```

The general form, with `<pipeline>`, `<version>` and `<genome>` as placeholders, is sub-step 5c of the nextflow-development skill in the bio-research plugin of Anthropic's knowledge-work-plugins repository.